An invite link is a shareable link that Admins and above on Claude Team and Enterprise plans can generate and pass to teammates, for example in a Slack channel, an email thread or a team wiki. It removes the need to enter individual email addresses. The link can be found and copied in Organization settings > Organization and access. Disabling it immediately invalidates all existing links, and regenerating it invalidates the previous one. Organizations that use SSO do not have invite links.